**My harness rewrites the tool list between requests. On Claude Fable 5.2 the Messages API rejects this, yet the same kind of request goes through as a batch. What's going on?**

You are running into preserved thinking, which Claude Fable 5.2 uses. The model's thinking blocks in the conversation history depend on what came before them. When a harness alters the system prompt, the tools, or an earlier message between requests, every thinking block positioned after the altered point becomes invalid.

The two APIs handle invalid blocks differently by default. The Messages API rejects the request. The Message Batches API drops the invalid blocks instead, which explains why your batch version isn't rejected. Apart from context editing and compaction, keep the history append-only so that no thinking is invalidated in either API.